SSO (single sign-on) is the way in for teachers who join a Claude for Teachers organization later, after the migration of existing accounts on the domain. They sign in with SSO and land directly in the organization of their US K-12 school or district. The admin sets this up earlier by connecting the identity provider and turning on automatic account creation.